Before linking his task boards to an AI assistant, the manager of a small bicycle repair shop asks a simple question: how do the messages travel between the two services, and is the connection checked?

For Trello and Claude, the answer comes from the Trello listing in the Claude marketplace, at claude.com/marketplace/plugins/trello. The listing describes the Trello MCP server, which lets Claude work with Trello boards, cards and tasks through natural language. It states: "All communication between Claude and Trello is encrypted for privacy and authenticated using security best practices." That covers both parts of his question. The listing claims encryption for privacy, and it claims authentication that follows security best practices, and it applies both to all communication between Claude and Trello.